# Code Review: Parsing Claude Compliance API Responses in Python

The Python code under review handles parsed JSON from the Compliance API's List organizations and List organization users endpoints, along with chat records.

```python
LABELS = {
    "claude_enterprise": "claude.ai Enterprise plan",
    "claude_team": "claude.ai Team plan",
    "claude_platform": "Claude Console",
}

label = LABELS[org["organization_type"]]
params = {"after_id": body["data"][-1]["id"]}
matches = chat["organization_id"] == org["uuid"]
custom_roles = [user["organization_role"]]
```

**The label lookup can crash.** `organization_type` is `null` for any organization outside those three kinds, such as a claude.ai organization on another plan. Anthropic can also introduce new values, and an unrecognized one should follow the `null` path.

**The paging uses the wrong scheme.** The `before_id` and `after_id` cursors come from the Activity Feed. Directory endpoints return a `next_page` token, which goes back unmodified in the `page` query parameter whenever `has_more` is `true`.

**The join compares different formats.** On chat records `organization_id` has the `org_` prefix, as it does on project and Activity Feed records and in most other Anthropic APIs. It is deprecated on chats and projects in favor of `organization_uuid`. The effective organization settings response, by contrast, puts the bare UUID in `organization_id`.

**The role is mislabeled.** `organization_role` is the built-in membership level: `admin`, `billing`, `claude_code_user`, `developer`, `managed`, `membership_admin`, `owner`, `primary_owner`, or `user`. Custom role-based access control (RBAC) assignments are an independent axis, returned by List roles.

The corrected version:

```python
label = LABELS.get(org["organization_type"], "Other")
params = {"page": body["next_page"]} if body["has_more"] else None
matches = chat["organization_uuid"] == org["uuid"]
membership_level = user["organization_role"]
```